**Circuit-dependent trademark tests in cease-and-desist triage**

Because the multi-factor test for likelihood of confusion (Polaroid, AMF or Sleekcraft) varies by circuit, the one used in the relevant forum carries an `[SME VERIFY]` tag asking for verification. A copyright claim is read differently, through access and substantial similarity. Dates visible in the incoming letter are screened for laches, limitations problems and, where US copyright statutory damages are concerned, registration timing. All of this is the guidance given to Claude by the cease-desist skill in the ip-legal plugin of Anthropic's claude-for-legal repository.